A Java developer who wants to tell Claude what a tool does and what its inputs mean can write those descriptions on an ordinary class. The Anthropic Java SDK derives the tool's JSON schema from that class and adds the text to it. A parameter's explanation sits above its public field in `@JsonPropertyDescription`, and the tool's overall purpose sits above the class in `@JsonClassDescription`. The two annotations come from Jackson's `com.fasterxml.jackson.annotation` package.

```java
import com.fasterxml.jackson.annotation.JsonClassDescription;
import com.fasterxml.jackson.annotation.JsonPropertyDescription;

@JsonClassDescription("Look up the status of an order")
static class GetOrderStatus {

    @JsonPropertyDescription("The order number")
    public String orderNumber;
}
```